Experimental builds are piling up on individual laptops, and an operations lead wants a way for colleagues to find and try one another's work. Spotify has an arrangement for this, according to Niklas Gustavsson, its Chief Architect and VP of Engineering. Speaking with Boris Cherny, creator of Claude Code, in an Office Hours interview, he said Spotify has an internal app store for prototypes. Employees can share their prototypes there, take a look at someone else's and try them out. The store is part of the infrastructure Spotify began building a few months before the interview, alongside a very simple way to build an end-to-end prototype in its mobile apps and backend. Gustavsson tied that effort to tools like Claude letting anyone express an idea in natural language and have it implemented. He said that Spotify's co-CEOs had prototypes in the store at the time.